**Hiding tool activity and reaching the newest message in Claude Code for VS Code**

When tool activity crowds a conversation in the Claude Code VS Code extension, press `Ctrl+Alt+F` (Windows/Linux) or `Ctrl+Option+F` (Mac) while the chat panel is visible to hide it or bring it back. That command, **Toggle Focus View**, needs extension v2.1.221 or later. To place keyboard focus on a permission prompt that is waiting for you, or on the latest chat panel message, run **Focus Last Message**, which needs v2.1.268 or later.